A drug safety specialist has been sent a long draft protocol and needs the parts on stopping treatment and reporting side effects. The draft was made with Anthropic's clinical-trial-protocol skill, from the healthcare plugin in anthropics/healthcare, whose Sections 7-12 are headed:

```
# 7. STUDY INTERVENTION
# 8. STUDY INTERVENTION DISCONTINUATION AND PARTICIPANT DISCONTINUATION/WITHDRAWAL
# 9. STUDY ASSESSMENTS AND PROCEDURES
# 10. STATISTICAL CONSIDERATIONS
# 11. SUPPORTING DOCUMENTATION AND OPERATIONAL CONSIDERATIONS
# 12. REFERENCES
```

Discontinuation and withdrawal are in Section 8. AE/SAE reporting, meaning adverse events and serious adverse events, belongs to Section 9, and the sample size appears in Section 10. She can search the merged `waypoints/protocol_complete.md` for those headers, since the skill's last step verifies that each one is present.